A sustaining engineer inherits an older file of design variants that names a CAD system she does not recognize, and she asks whether its numbers can still feed a comparison. They can, under the variant manifest contract of the claude-for-manufacturing plugin (GitHub repository anthropics/claude-plugins-official). The manifest's `cad_backend` header field identifies the CAD backend, and its allowed values are `fusion` and `none`.

When an older manifest holds any other value there, the `trade-study-report` skill, which scores the variants, degrades and does not block. It reads the rows as given and says that the backend named is not one this plugin supports, so the manifest's document references cannot be reopened. She can use the recorded values, but the plugin cannot reopen the variant documents that those rows refer to.